**Q: Tiny jobs, done in seconds. Can I get 30-second federated tokens? And is the scope mine to pick?**

Thirty seconds is below the minimum. On a Workload Identity Federation rule for the Claude API, `token_lifetime_seconds` ranges from 60 to 86,400, so 60 is the shortest lifetime available. Left alone, it defaults to 3,600 seconds.

The rule's OAuth `scope` defaults to `workspace:developer`, which grants the same access as a workspace API key. You don't always control it, though, because some products lock the scope when you create the rule from their flow. The MCP tunnels create-tunnel modal is one example: the rules it creates are scoped to `workspace:manage_tunnels`.